Schools license a lesson-planning tool and connect it to whichever Claude access they already have. Teachers paste links to science articles for Claude to turn into worksheets. The vendor bundles its own scraper, fearing that built-in page reading is missing on some platforms.

Through the Messages API, the web fetch tool works with all models on every listed platform:

- Claude API
- Claude Platform on AWS
- Claude Models on Google Cloud (Anthropic managed)
- Microsoft Foundry hosted on Anthropic
- Microsoft Foundry hosted on Azure

One limit applies. Azure-hosted Foundry deployments support only `web_fetch_20250910`, without dynamic filtering (Claude running code to filter fetched content), response inclusion or cache bypass. A single definition for all schools should therefore use that basic version in the request's `tools`:

```json
{"type": "web_fetch_20250910", "name": "web_fetch", "citations": {"enabled": true}}
```